**`harness_sha` and `harness_paths`**

`harness_sha` is a field of `_state.json`, the state file of the `/claude-api hillclimb` workflow for improving a Claude-powered app against a fixed eval. The eval runner writes the value when it is invoked with `--approve-harness`, and nobody should edit it by hand. Its companion key, `harness_paths`, lists the files that make up the eval harness, for example the script that runs the eval and the script that grades it:

```json
{ "harness_paths": ["eval/run-eval.mjs", "eval/grade.mjs"] }
```